# Review notes on a draft Claude rollout plan

A verified nonprofit on Claude Team, with fewer seats than staff, drafted this plan for launching its AI use policy.

> 1. Verify our domain, then invite staff once it shows as verified.
> 2. The policy applies only to people who get seats.
> 3. Staff will tell Claude where the policy is.
> 4. Send the director the draft policy alone.
> 5. Review the policy only when someone complains.

**Item 1.** Reverse the order. Domain verification needs the person who manages your website domain to add one DNS record, and the verified status can take up to two days to appear. Send invitations and the announcement today, and let IT follow.

**Item 2.** Keep the policy organization-wide from the first day. Handle the shortage with waves: begin with the teams whose check-in answers about AI use showed the most activity, and tell the rest when their turn comes.

**Item 3.** This works, since the policy lookup skill in the Claude for Nonprofits plugin asks for the location on first use. An Owner can remove the step with one line in Organization settings > Organization and access > Organization instructions, for instance "Our AI use policy is the document called AI use policy in the shared Policies folder".

**Item 4.** Forward two Privacy Center articles too: "Is my data used for model training?" and "How long do you store my organization's data?" Certifications, sub-processors, security documentation and contractual data terms are in the Anthropic Trust Center and the Data Processing Addendum.

**Item 5.** Set a 90-day reminder. Review earlier if Anthropic's data handling changes, if you want to connect a system with client or donor data, or if the policy owner keeps getting a question the policy leaves unanswered.